**One name, two meanings: `iss` in Claude Platform OAuth**

The name `iss` appears twice in a Claude Platform OAuth (beta) integration, and it identifies a different party each time.

The first `iss` travels outward, inside the client assertion. This JWT authenticates an app to `auth.claude.com` through a variation of the `private_key_jwt` method of RFC 7523. The variation is in who signs: the app's identity provider issues and signs the JWT, and the app doesn't. Its `iss` is therefore the provider's issuer URL, written exactly as it was registered through Workload Identity Federation. `auth.claude.com` checks the assertion against the keys registered for that issuer and against the app's settings.

Four more claims are required beside `iss`:

- `sub` is the back end's subject.
- `aud` is a single audience, the **Expected audience** from the app's **Client authentication** tab. It isn't the client ID or the full URL of the endpoint being called.
- `iat` is when the provider issued the JWT.
- `exp` falls no later than the issuer's maximum lifetime after `iat`, which is 1 hour by default.

The second `iss` travels inward, as a query parameter on the redirect that follows a person's approval. Its value is `https://identity.anthropic.com/users`. The app confirms that the parameter is present and equal to that string. The same redirect carries `state`, which has to equal what the app sent, and `code`, the authorization code for the token endpoint.

| Field | Checked by | Value |
| --- | --- | --- |
| Assertion `iss` | `auth.claude.com` | The provider's issuer, such as `https://idp.example.com` |
| Assertion `aud` | `auth.claude.com` | The app's setting, such as `https://auth.claude.com` |
| Callback `iss` | The app | `https://identity.anthropic.com/users` |